**Managing an organization's external key configs**

Six operations cover the handling of an organization's external key configs in the Claude API. A caller can create a config, list the existing ones, get one by ID, update it, delete it, or validate it. All six share the base path `/v1/organizations/external_keys`, and together they are called the External Keys endpoints. Create and list use the base path directly, while the other four add `{external_key_id}` to it.